**Q: I'm calling the Claude API over raw HTTP. I've always thought `x-api-key` was the only header that takes a key. Should I add `Authorization` as well, to be safe?**

No, send one or the other. A direct HTTP request can carry a Developer API key (the secret created in the Claude Console for calling Claude) in the `Authorization` header, after the word `Bearer`. The `x-api-key` header is a legacy alternative that you can still use in its place, but a request should include only one of the two. A Messages request using `Authorization` begins like this:

```http
POST /v1/messages
Authorization: Bearer YOUR_API_KEY
anthropic-version: 2026-10-21
content-type: application/json
```

Replace `YOUR_API_KEY` with your key.